**`session.status_idle` in a session with async tools**

In Claude Managed Agents (beta), `session.status_idle` is the event that marks a session going idle, and it can list tool calls awaiting an answer. Clients built for sessions without async tools may run whatever this event lists. That approach needs updating for async tools, the setting that lets the agent keep working while its tool calls run. The client acts on each call's own event, such as `agent.custom_tool_use`. One call can appear in several idle events, so the client executes each call a single time.